After Claude produced a strong acknowledgement letter for a named donor, a fundraising assistant wondered whether she should rate the response. Her organization's AI policy didn't mention it, so she asked the admin, who had no written answer either.

Claude Academy's tutorial for nonprofits on the Team and Enterprise plans closes that gap in the policy section on how Claude handles the organization's data. That section should say whether Claude's feedback buttons are on or off. When they are on, the example text adds an instruction for staff: don't submit feedback on conversations that contain client or donor details. The admin's finished line reads, "The feedback buttons are on; don't submit feedback on conversations that contain client or donor details." Under that rule, the assistant leaves this conversation unrated because it includes a donor's name.